**Continue with Claude dialog box: account-based exceptions**

The **Continue with Claude** dialog box, shown by the beta feature sign-up from your connector, doesn't appear in these account situations:

* The person already has the connector and has completed sign-in to your product. Removing the connector and adding it again brings the dialog box back.
* The person is in a Claude Enterprise organization.
* The person is adding the connector for a whole Team organization. Members see the dialog box when they first connect.
* An admin manages how members sign in to the connector.

Your connector's test page on claude.ai is an exception: it can show the dialog box to Enterprise accounts.